**Will the summary still work with a new prompt or another model?**

Yes. After compacting a `claude-opus-5-6` conversation on the Claude API, you can change `system`, change `tools`, or move to a different model that supports on-demand compaction, and the summary is not rejected. The risk lands on thinking blocks in the turns you retained behind it, which such a switch can invalidate. Any broken condition for preserved thinking shows up the same way: those blocks fail the first time a subsequent request includes them. The piece that stays accepted throughout is the compaction block, part of the `compact-2026-09-04` beta.